**I'm new to administering Claude Code. If I leave a model off our allowlist, what happens when someone tries to use it in a cloud session? Could they start on an allowed one and swap later?**

Both moves are blocked. Switching models partway through a Claude Code cloud session is rejected if the `availableModels` allowlist excludes the requested model. Starting is checked as well: provided the `availableModels` list in your server-managed settings (the ones set in the admin console) has at least one entry, the server refuses a request to begin a cloud session on an excluded model, whether it comes from claude.ai/code or from the Claude Desktop app.